Placeholder substitution, the feature that keeps an `environment_variable` vault secret hidden from an agent in Claude Managed Agents (beta), applies to outbound requests only. When a client in the sandbox uses the stored secret to fetch a session token, for example with an OAuth client-credentials grant, the returned token enters the sandbox unredacted. For flows built on an exchange like this, perform the exchange yourself and store the resulting token in the vault instead of the original secret.